**Default members of `computer_toolset_20260801`**

The `computer_toolset_20260801` computer toolset in the Claude API's beta Messages API enables every member by default, and zoom is included in that default. Members are the individual parts of the computer tool family, such as `screenshot` or `scroll`. The model is served the family's tool, and any member disabled through `configs` is removed from that tool's schema. The entry below disables zoom and leaves the other members on.

```json
{
  "type": "computer_toolset_20260801",
  "configs": { "zoom": { "enabled": false } }
}
```